The team behind a city transit assistant declared a tool for every bus stop, 12,000 in all, each with `defer_loading: true`. They added just two tools mid-conversation, so an `available_tools_limit_exceeded` error puzzles them.

On Claude Platform's Messages API, that value of `error.details.error_code`, returned with a 400 status, covers more than tools defined in messages. It is also returned when over 10,000 deferred tools are available after any message, and when the rendered tool text exceeds 4 MB (4,194,304 bytes). The team's deferred count is over the first limit. A single tool with a stop ID in its `input_schema` would bring it down.

The remaining triggers concern tools defined after the first user message: more than 10,000 available, or available definitions above 4 MB. Defining tools in a message is a beta feature using the `inline-tools-2026-09-15` header, on supported models such as `claude-opus-5-6`.